The `system` prompt of a Claude Managed Agents (beta) agent states when a workflow run should begin. With dynamic workflows enabled in the `multiagent_20261001` block (not accepted on Amazon Bedrock), the agent starts a run, a background program using many agents, when its prompt says the task calls for one. A contract-review agent uses this text, which also names the small jobs that need no run:

```text
You review contracts. When you're asked to review more than a few contracts, start a workflow run that reads them in parallel and combines the findings. Review one or two contracts yourself, without a run.
```